A newsletter editor, Owen, has put off telling Claude Cowork how he works because he can't think of everything it should know. Meanwhile, he has asked it four times this week to stop using Oxford commas.

Global instructions, the standing brief in Settings that Claude references during every session, don't need to be complete on day one. Owen can start with a few sentences about his role, his shorthand and his usual deliverables. The rest shows up as he works with Cowork. A correction that he keeps repeating is a good candidate to add, and "don't use Oxford commas" is exactly that kind of correction. So is a request like "share the bottom line up front in your responses." When Owen catches himself giving the same note again, he can open Settings, add it as a line in his global instructions, and save.